**Q: Can Terraform show me what spend limit each person in my Anthropic organization ends up with?**

Yes. The Anthropic Terraform provider, installed from the source address `anthropics/anthropic` and currently in public beta, has a data source called `anthropic_effective_spend_limits`. It reports the effective spend limits of organization members along with what they have spent, and it returns the results as rows in a read-only list named `items`.

```hcl
data "anthropic_effective_spend_limits" "all" {}

output "limits" {
  value = data.anthropic_effective_spend_limits.all.items
}
```

Because the provider is beta pre-release software, Anthropic warns that breaking changes may require updates to your configuration. `anthropics/anthropic` is the only official source address for the provider.